`orgPluginSettings` and `managedMcpServers`, two Claude Desktop settings for third-party (3P) deployments, received updated help text in v5.11492.0 (2026-11-12). The new help said to write a plugin server's name exactly as the plugin declares it, capitals included. A name entered in either setting should therefore match the plugin's own spelling and capitalization.